**A manual step in Claude Enterprise offboarding**

Teams that automate offboarding for a Claude Enterprise organization need a separate path for departing admins. A script using an Enterprise Admin API key can work with the Admin API's members and invites endpoints, but removing an organization admin is outside what the API allows for this organization type. Route those cases to someone who can open https://claude.ai/admin-settings, the claude.ai organization settings, and carry out the removal there.